A platform engineer at a recruiting-software company plans to shorten how long review files live in an Amazon S3 bucket, from the default down to 90 days. He expects only future files to be affected and tells colleagues that the older ones will stay.

That expectation is wrong for customer-owned storage in Enterprise Frontier Safeguards (EFS), the beta on Claude Platform that keeps data in a bucket in your own cloud account. The value in question is `ReviewExpiryDays` in CloudFormation, or `review_expiry_days` in Terraform, which governs when Safety Case files and your team's responses expire. A new number covers files already in the bucket as well. Dropping from 2,555 to 90 can therefore expire older files and remove earlier versions. Files expire even with a review unfinished, so he should consult his Anthropic account team before going low.